**Is there some parameter on `memories.retrieve` to fetch a memory as it looked last week?**

That call is the wrong tool for history. For Claude Managed Agents memory stores (public beta), `memories.retrieve` always returns the current head, meaning the newest state of the memory. Earlier states live in memory versions, the immutable `memver_...` snapshots created on every mutation, and they have their own endpoints under `client.beta.memory_stores.memory_versions`.

In the Python SDK, list the versions of the memory, pick the one you want, and retrieve it:

```python
for v in client.beta.memory_stores.memory_versions.list(store.id, memory_id=mem.id):
    print(f"{v.id}: {v.operation}")

version = client.beta.memory_stores.memory_versions.retrieve(
    version_id, memory_store_id=store.id
)
print(version.content)
```

To reach a particular period such as last week, the list accepts `created_at_gte` and `created_at_lte` filters.